Tobias, a major gifts officer at a small college, has an inline gift pyramid open in the Claude app, showing the gifts and qualified prospects a campaign needs at each tier. One upper tier worries him, and he wants to know how far short a college like his usually falls.

He can click that tier. Claude compares the tier's prospect requirement against a typical pipeline for an organization of his size, names the gap, and gives the two or three ways campaigns usually close it. The comparison is with a typical organization, so Tobias should check it against his own prospect list. A typed follow-up can ask the same thing: "Focus on the $100K to $250K tier. How many qualified prospects do I realistically need, how many does a typical org my size have at that level, and what do campaigns usually do when the gap is that big?"